Reviewing a plan before Claude starts, approving edits one at a time, and undoing changes are all possible without leaving VS Code. So is keeping several conversations going side by side, picking up an earlier one, aiming Claude at specific files, or changing models. Adding plugins or MCP servers, letting Claude use Chrome, checking usage, and switching accounts round out the list. Together these are the main features of the Claude Code extension for VS Code.